**Board-ready talking points from Claude's budget scenarios**

Board-ready talking points are a follow-up to request once Claude has drawn budget scenarios in chat. Claude writes one sentence per scenario, and each sentence states the real tradeoff rather than the numbers. A prompt for this is: "For each of the three scenarios, write me the one sentence I'd say to the board. The real tradeoff, not the numbers."